**Q: The "Chat" and "Cowork" options vanished from my message box in Claude. Did something break?**

Nothing broke. When those two options no longer appear in the message box, you have the new Claude experience, which combines chat and Claude Cowork.

The combined experience is available on Pro, Max, and Ultra plans. Team and Enterprise plans have it only where Chat and Cowork unified is turned on.

Expect a practical side effect: some steps for working with projects in Cowork may look different in the new experience. If a walkthrough for creating or managing a project doesn't quite match your screen, that may be the reason.